How many rounds of revision does an agent get? A developer generating onboarding handbooks for a restaurant chain wants more passes on a long document and considers asking for 50.

The setting in Claude Managed Agents is `max_iterations`, a field of the `user.define_outcome` event. That event starts a session in which the harness grades each iteration against your rubric and the agent revises until it passes. The field is optional. Leaving it out gives the default of 3, and the maximum is 20, so 50 is out of range. A TypeScript kickoff at the ceiling looks like this:

```typescript
await client.beta.sessions.events.send(session.id, {
  events: [
    {
      type: "user.define_outcome",
      description: "Write the onboarding handbook as handbook.md",
      rubric: { type: "text", content: "- No placeholder text, TODOs, or empty sections remain" },
      max_iterations: 20, // optional; default 3, max 20
    },
  ],
});
```

The kickoff is this event alone, without a `user.message`.